**The files are fine, the scan just didn't finish. How do I get the same plugin files scanned a second time from code?**

The Plugins API has no request for a new scan, and reading a version through it never starts one. What code can do is upload the same files as a new version, because the new version gets its own content scan. This works only for an organization-owned plugin in a `manual` marketplace, and if the plugin is not pinned, members can lose it after the upload.

The other route is outside the API: claude.ai may offer a retry of the scan. If neither way is open to you, contact support.